A robotics lab wrote its own small scheduler. Whenever an agent job arrives, the scheduler starts the process that executes it on a lab machine. The lab now wants the agent to keep calibration notes across jobs and is listing what the scheduler must hand over at launch.

Memory stores in Claude Managed Agents, a beta on the Claude API, hold such notes. On a self-hosted environment, a worker claims a work item for a session, then downloads the session's stores and syncs changes back. One requirement applies directly to the lab's design: when your own code launches the worker, that code must forward the work item's secret to it.

The scheduler therefore passes the secret along to the worker it starts. The other requirements still hold: a worker that mounts memory stores, a POSIX filesystem, and a writable `/mnt/memory` directory.